The set of things attached to a Claude Managed Agents session is not frozen at creation. If a second CSV turns up while a session is open, it can be uploaded and attached, which produces a resource with a `sesrsc_` ID; attachments can also be listed and detached. PHP code does this with the Claude SDK's beta methods `add`, `list` and `delete` on `$client->beta->sessions->resources`.

```php
use Anthropic\Core\FileParam;

$file = $client->files->upload(
    file: FileParam::fromResource(fopen('data.csv', 'r'), contentType: 'text/csv'),
);
$resource = $client->beta->sessions->resources->add(
    $session->id,
    type: 'file',
    fileID: $file->id,
);
```